**Q: The Cookbook's model-graded eval prints a score of about 67%. Doesn't that mean Claude's grading was only right two-thirds of the time?**

No, that number scores the answers being graded, not the grader. In the Claude Cookbook recipe "Building evals" (March 3, 2024), the Claude-based grader ran on a three-question open-ended eval and printed `Score: 66.66666666666666%`, meaning two of the three outputs were labeled 'correct'.

The questions asked for a workout plan, an email to Jane, and the winner of the 2024 Super Bowl. The recipe expected a wrong answer on the Super Bowl question, because the game came after the training cutoff of the model being tested. It presents the result as Claude analyzing and grading responses with a high level of accuracy while saving human time. To know how a Claude grader does on your own task, try it and read some samples.